**Q: I've been building with LLMs for a while, and I always assumed we chopped tasks into pieces only because models handled long context badly. With Claude 4.x that's obsolete, right?**

Not according to Anthropic. Its guide "Best practices for prompt engineering for 2026" says that even with the improved context awareness of modern models, including Claude 4.x, breaking large tasks into smaller, discrete chunks remains valuable. The reason it gives is not context limitations but focus: splitting helps the model do its best work within a very specific set of requirements and scope.

In the guide's words, "A focused task with clear boundaries consistently produces higher quality results than trying to accomplish multiple objectives in a single prompt."